An invitation to join an organization through the Claude API is always in one of four states. It can be `"pending"`, `"accepted"`, `"expired"`, or `"deleted"`, so a program that branches on invite state has four cases to handle. The value is found in the `status` field of `BetaOrganizationInvite`, the object returned by the beta organization endpoint Create Invite at `POST /v1/organizations/invites`.